The Attention connector for Claude supports five kinds of work on sales conversations, all requested through natural language. A user can query call transcripts across their team, surface objections and trends, review scorecards, analyze deal health, and create shareable snippets. The transcript queries are not limited to the user's own calls, since Attention's Claude marketplace listing describes them as reaching across the team.